**Common pitfalls in plugin-dev's system prompt design guide**

Plugin-dev's system prompt design guide, part of the agent-development skill for Claude Code plugins, lists three common pitfalls in agent system prompts, each with a bad example and a reason.

- Vague responsibilities, such as "Be helpful", are "Not specific enough to guide behavior."
- Missing process steps, as in "Analyze the code and provide feedback", mean the agent doesn't know how to analyze.
- Undefined output, as in "Provide a report", leaves the agent not knowing what format to use.